Three outcomes are possible for a rewrite of earlier turns that invalidates reasoning on a Claude model with preserved thinking: removal, replacement by an append-only form, or measurement followed by a decision. Removal suits things nobody intended, like an unneeded timestamp in `system` or a plugin arriving inline on the second request. Replacement suits intended behavior, like a compaction the product depends on or a reset the user invokes to begin a new conversation, with measurement as the fallback if no append-only form exists yet. The kinds are called accidental and deliberate edits.